Brackets or no brackets around `"monthly"`? Python code that both reads and writes Claude Enterprise caps through the Spend Limits API needs both forms, so the same variable should not be reused unchanged for the two calls. Reading filters with a list, as in `period=["monthly"]` for `effective.list`. Writing names one period, as in `period="monthly"` for `set`.

```python
client = anthropic.Anthropic()
period = "monthly"

limits = client.beta.organization.spend_limits.effective.list(
    user_ids=["user_01JkLmNoPq"], period=[period]
)

spend_limit = client.beta.organization.spend_limits.set(
    scope={"type": "user", "user_id": "user_01JkLmNoPq"},
    amount="75000",
    period=period,
)
```